**Per-subagent reasoning effort and permissions in the Claude Agent SDK: possible?**

Both have optional fields in `AgentDefinition`. `effort` sets the reasoning effort level for that agent and accepts `'low'`, `'medium'`, `'high'`, `'xhigh'`, `'max'` or a number. `permissionMode` takes a `PermissionMode` value and sets the permission mode for tool execution within the agent. That mode isn't applied unconditionally: the subagent inheritance rules decide when it applies, so don't assume that setting it always takes effect. This Python example raises the effort for a reviewer:

```python
from claude_agent_sdk import AgentDefinition

reviewer = AgentDefinition(
    description="Expert code review specialist.",
    prompt="You are a code review specialist.",
    effort="high",
)
```